"Kid swimming for Stanford — ask about the meet" illustrates the kind of personal talking point a client review prep document can hand an advisor. Alongside such points it lists signs of concern or dissatisfaction and life events or upcoming dates (birthdays, anniversaries, family milestones, health, a job change, a home purchase), writing "none noted" for either when nothing turned up. Every item is attributed, for instance to a customer relationship management (CRM) field or to a meeting-intelligence tool's meeting date or ID. These entries make up Relationship Signals in the `/pre-meeting` template of Anthropic's Claude for Financial Advisors plugin.